**Q: If someone on our Claude Enterprise plan installs a plugin that includes a connector, don't they effectively bypass the access limits we set on their group?**

No. A plugin can't give a member a connector or capability that the member's groups don't include; it works with what is already there. What a plugin does is bundle skills (folders of instructions, scripts, and resources that Claude loads when a task needs them) with other components, such as connectors and sub-agents, so that a whole toolkit installs at once. You also don't need a separate rule for plugins. Your governance posture, meaning the organization's rule for who may create, share, and scale customizations, covers skills and plugins alike.